**Policies containing only `isDxt*` keys (Claude Desktop v2.37337.1)**

The `isDxt*` keys (`isDxtEnabled`, `isDxtSignatureRequired`, `isDxtDirectoryEnabled`) were former managed-configuration names removed in Claude Desktop v2.37337.1 on 2026-10-13. What happened to a policy holding nothing but those names depended on where it lived. A macOS profile or Windows user policy was no longer read as managed configuration, so the device became unmanaged. A Windows machine policy or Linux managed settings file was reported as a configuration error, and local settings stayed disabled.